Diego wrote a few skills of his own, including one for drafting release notes, and keeps them in `~/.claude/skills/` on his laptop. He connects Claude Desktop to a build server, asks for release notes, and his skill isn't there, although skills from his Claude account are.

The cause is how an SSH session works. It runs Claude Code on the remote machine, and Desktop brings only part of the local setup. Most of the skills in a Claude account are copied over, but the computer's `~/.claude/skills/` folder is not. To use his own skills, Diego copies that folder to `~/.claude/` on the build server, so that it sits at `~/.claude/skills/` there as well. He then starts a new session on the server.